Support tickets at Amara's company often hinge on whether a vendor is down, so she wants her approval workflow to let Claude in the support Slack channel look at `status.example.com`, which needs no password. The Claude Tag API (beta, Claude Enterprise plans) handles this with a domain entry, a rule in a bundle that allows or blocks a host. Using a key with the `write:claude_tag` scope, her workflow sends:

```bash
curl -X POST \
  "https://api.anthropic.com/v1/organizations/claude_tag/bundles/$BUNDLE_ID/domains" \
  -H "content-type: application/json" \
  -H "x-api-key: $ANTHROPIC_API_KEY" \
  -H "anthropic-version: 2026-10-21" \
  -H "anthropic-beta: experimental-claude-tag-2026-10-21" \
  -d '{
    "match": {"hosts": ["status.example.com"]},
    "action": {"type": "allow"}
  }'
```

Setting `action.type` to `block` blocks the host instead, although Claude's fetch tool and plain HTTP requests follow the environment's network access rather than a block entry. If the channel's environment already allows the host, an allow entry limits Claude to its own methods and paths.